**Q: With the C# tool runner, how do I execute the tool myself and add an extra user message after its result?**

Take over message history, meaning you append the turn yourself. In the beta tool runner of Anthropic's C# SDK for the Claude API, find the tool use block, skip turns with nothing to run, build the result, and push everything. Here `runner` comes from `client.Beta.Messages.ToolRunner` and `getWeatherTool` is your tool:

```csharp
await foreach (var message in runner)
{
    var toolUseBlock = message
        .Content.Select(block => block.TryPickToolUse(out var toolUse) ? toolUse : null)
        .FirstOrDefault(toolUse => toolUse is not null);

    if (message.StopReason != "tool_use" || toolUseBlock is null)
    {
        continue;
    }

    var toolResult = new BetaToolResultBlockParam(toolUseBlock.ID)
    {
        Content = await getWeatherTool.ExecuteAsync(toolUseBlock, default),
    };

    runner.PushMessages(
        new BetaAssistantMessageParam
        {
            Content = new BetaMessageContentParam(
                JsonSerializer.SerializeToElement(
                    message.Content.Select(block => block.Json).ToArray()
                )
            ),
        },
        new BetaUserMessageParam { Content = new List<BetaContentBlockParam> { toolResult } },
        new BetaUserMessageParam { Content = "Please be concise in your response." }
    );
}
```

The `continue` branch leaves state untouched so the loop ends normally. The pushed order is assistant turn, tool result, then follow-up.